**Limiting a Slack bot's reach with invitations**

Channel invitations decide what the briefing bot can reach in Slack: it has access only where someone has run `/invite @Daily brief`, and that covers both the channels to be read and the one that receives the post. The bot belongs to an app with the scopes `channels:history` and `chat:write`, built from a one-click link encoding `slack/manifest.yaml`. Its Bot User OAuth Token (`xoxb-...`), found under OAuth & Permissions, is what the Daily brief quickstart in `anthropics/claude-quickstarts` uses during setup.